The Twelve Data connector for Claude includes ten tools whose names refer to companies and corporate events. They appear among the 24 tools in its Claude marketplace listing under these identifiers:

```
get_company_info
get_company_news
get_financials
get_statistics
get_analyst_data
get_earnings
get_dividends
get_splits
get_ipo_calendar
get_regulatory_data
```

Every name in this group starts with the prefix `get_`.